**Security Center is off** is the message on the Security posture page in claude.ai while the page is turned off. Every member who can see the page gets this message and no results. Owners, Primary owners, and members whose custom role has **Owner access** also see a **Turn on** button. Members whose only access comes from the **Security posture** row of a custom role's **Admin permissions** tab get no button; a notice tells them to ask an organization owner to turn the page on.